**Choosing between the automatic copy and the wizard**

Someone who wants claude.ai chats and projects inside Claude Desktop on 3P shouldn't wait for them to arrive on their own. The app's automatic copy deals with work stored locally under a previous third-party configuration. For claude.ai history, and for sessions on this computer that are still missing after the automatic copy ran, open the import wizard, which your administrator must first enable.